**Who owns a Sign in with Claude connection, the user or their organization? And can one person hold several with my app?**

The user owns it, and the limit is one. For sign-ins that ask only for sign-in scopes, the sign-in connection (the record of a lasting link between your app and a Claude account) belongs to the individual user and not to any organization. Each user has at most one sign-in connection with a given app.

For your data model, a user therefore has either no sign-in connection with your app or exactly one. An organization linking your app for billing is a separate case, handled as a linked customer. Sign in with Claude is in beta, so this behavior can change.